**How do I know which answering style a session needs?**

When another part of your system created a Claude Managed Agents (beta) session, your handler has to find out whether the agent keeps working while its tool calls run, since that decides how calls get answered. The session response tells you through `async_tools`, spelled `asyncTools` in Java and PHP and `AsyncTools` in C# and Go. Write the check so that an unfamiliar field, or an unfamiliar `type` value (`Type` in C# and Go), doesn't break the handler.